A museum's visitor guide app opens with a scripted welcome: "Hello! Ask me about any exhibit." The developer stores that welcome as the first entry of the chat history under the assistant role and plans to send the history to Claude unchanged.

That list would break a rule of the Claude Messages API: the first message in `messages` must have the role `user`. One fix is to show the welcome only in the interface and begin the list with the visitor's first question. In the Anthropic Python SDK, standing instructions can go in the `system` parameter.

```python
import anthropic

client = anthropic.Anthropic()
response = client.messages.create(
    model="claude-opus-5-6",
    max_tokens=1024,
    system="You are a museum guide.",
    messages=[{"role": "user", "content": "What is a trilobite?"}],
)
```

Assistant replies are appended after that opening user message as the conversation continues.